When a Model Context Protocol (MCP) client needs discovery under the stateless design, it has exactly one RPC for the job, `server/discover`. Capabilities travel another way: they are handled on each request, in the `_meta` field or through the `subscriptions/listen` RPC. Previously a single monolithic initialization handshake covered both protocol negotiation and capability discovery. Splitting it into single-purpose RPCs is a core principle of SEP-2575, the Final-status MCP proposal created on 2025-06-18, which stands as a historical record of the accepted design.